`sandbox.warmPoolSize` is the setting of the `cma-sandboxes` Helm chart that sizes the warm pool, the set of sandbox pods kept ready for Claude Managed Agents sessions on a Kubernetes cluster. On the upstream Agent Sandbox controller its default is 2 pods. The GKE Agent Sandbox add-on behaves differently: its pool stays empty, and a session's sandbox is created only when that session's first work item arrives. Measured on a GKE Sandbox node that had already pulled the image, creation to a running pod took about eight seconds.